A procurement lead at a furniture manufacturer receives three documents in one morning: a supplier contract, a confidentiality agreement and the terms for a new software subscription. Her company has standard positions for when it is the buyer, and she wants each document checked against them.

Commercial Legal, a plugin listed in the Claude marketplace on claude.com, is described as doing this job. According to its listing, it reviews vendor agreements, NDAs (non-disclosure agreements) and SaaS (software-as-a-service) subscriptions against a team's playbook, meaning the set of contract positions the team works from. The playbook can be sales-side or purchasing-side. Her team would use a purchasing-side playbook, while a colleague negotiating with customers would use a sales-side one. To get the plugin, she opens its marketplace page and selects "Add to Claude".